**Can someone show me what "too wordy" versus "about right" looks like in a skill?**

Take a section of an Agent Skill's `SKILL.md` about extracting text from PDFs. The verbose version begins by explaining that PDF is a common file format holding text and images and that you'll need a library. The agent knows all that. A better version goes directly to the instruction and a short Python example:

````markdown
## Extract PDF text

Use pdfplumber for text extraction. For scanned documents, fall back to
pdf2image with pytesseract.

```python
import pdfplumber

with pdfplumber.open("file.pdf") as pdf:
    text = pdf.pages[0].extract_text()
```
````

This names the library to use, gives a fallback for scanned documents and shows the call, which are the parts the agent wouldn't settle on unaided.